**Q: Does the legal-clinic plugin treat a California small claims appeal like a regular civil appeal, with about 60 days for both?**

No, the small claims window is shorter. In the California plausibility bands of the legal-clinic plugin (Anthropic's claude-for-legal repository), a California civil notice of appeal sits at about 60 days after notice of entry, citing California Rules of Court (CRC) 8.104. That row warns to confirm the triggering event: notice served versus notice mailed. A small claims appeal sits at about 30 days after the clerk mails notice of entry, citing Code of Civil Procedure (CCP) § 116.710, with a note that the de novo scope is limited.

Each number is a rough plausibility window for catching gross arithmetic errors, and the citations are `[model knowledge — verify]` unless the supervisor has replaced them.